**Q: I pinned my MCP server's version in the `npx` command. Are its dependencies locked too?**

Typically not. A version pin with a launcher such as `npx` or `uvx` covers only the top-level package of the Model Context Protocol server. Its transitive dependencies (the packages it pulls in, and the ones those pull in) are usually resolved fresh at install time. That gap is exactly where a compromised dependency gets in, even when the server's author is honest.

To freeze everything, run the server from a container image pinned by digest, written in this form:

```
image@sha256:...
```

A digest pin fixes the whole dependency tree along with the server. A pin of either kind still needs deliberate updates, because it holds you on a vulnerable release after an advisory lands.